# Decision guide: native Windows or WSL for Claude Code

A Windows user can run Claude Code natively or inside a WSL distribution. The location of your projects and the features you need settle the choice.

**Choose native Windows for Windows-native projects and tools.** The install command runs from either PowerShell or CMD, without Administrator rights. Neither terminal gives you a different product: the terminal only determines which install command to paste. Look for `PS` at the start of the prompt. `PS C:\Users\YourName>` means PowerShell, while `C:\Users\YourName>` means CMD. Sandboxing is not supported on native Windows.

On native Windows you also choose which shell tools Claude Code has:

| Setup | Shell tools |
| - | - |
| No Git for Windows | PowerShell tool |
| Git for Windows, claude.ai or Console account | Bash tool through Git Bash, plus the PowerShell tool, on by default |
| Git for Windows, in an Amazon Bedrock, Google Cloud's Agent Platform, or Microsoft Foundry session | Bash tool through Git Bash, plus the PowerShell tool when enabled with `CLAUDE_CODE_USE_POWERSHELL_TOOL=1` |

Where Git for Windows is installed, a value of `0` for `CLAUDE_CODE_USE_POWERSHELL_TOOL` switches the PowerShell tool off.

**Choose WSL 2 for Linux toolchains or sandboxed command execution.** WSL 1 is the fallback if WSL 2 is unavailable, and it does not support sandboxing. In either version, open the WSL distribution and run the Linux installer there:

```bash
curl -fsSL https://claude.ai/install.sh | bash
```

Both installing and launching `claude` happen in the WSL terminal, not in PowerShell or CMD. WSL setups do not need Git for Windows.